**Handling a turn with an unknown number of tool calls**

A Claude API client cannot assume how many tools Claude will request in an assistant turn, because there may be one call or several. A single routine covers both cases. Gather every `tool_use` block (the tool requests) from the turn, run each tool, and place the outputs together in one user message before continuing. Leave no request unanswered: every output is sent as a `tool_result` block matched to its call through `tool_use_id`.